The Sprinto plugin in the Claude marketplace counts vendors among the things it helps authorized organization users manage. Its vendor and provider tools include:

```
action__ADD_VENDORS
action__ADD_VENDOR_DOCUMENTS
action__ADD_VULNERABILITY_SCANNING_PROVIDERS
```

All three names use ADD with a plural object: vendors, vendor documents and vulnerability scanning providers. The plugin's page is claude.com/marketplace/plugins/sprinto-mcp-plugins.